A bookkeeper who supports a language school has taken over its enrolment agreements. He is less interested in sending new ones than in follow-up and housekeeping, and he wants to know which named actions are available for that work.

In the RIA Sign plugin for Claude, which sends documents for electronic signature via WhatsApp, twelve tools manage envelopes, templates and the account. An envelope is what RIA Sign tracks when a document is out for signature, and a template is a reusable contract with placeholders.

- Envelopes: `get_envelope`, `list_envelopes`, `cancel_envelope`, `send_reminder`, `download_signed_pdf`
- Templates: `save_template`, `edit_template`, `get_template`, `list_templates`
- Account: `list_contacts`, `get_usage`, `upgrade_plan`

With these, the bookkeeper can track envelope status, send reminders, cancel envelopes, download signed PDFs, and list the school's contacts, templates and usage from Claude.